**Q: Supervisory, orchestrator, router. Are these three separate architectures?**

They are three names within one family. Anthropic's "Building Effective AI Agents" guide groups them under centralized multi-agent systems, which use hierarchical patterns: a central supervisor delegates tasks to specialized agents, and this creates clear chains of responsibility similar to those in effective human organizations. The guide treats each name as a slightly different permutation of centralized control. Some implementations concentrate mainly on delegating tasks, others on routing decisions, and still others on full orchestration of how the agents interact. What they share is a single controlling agent at the center.